Re-created reasoning is where extra spending can come from when stale `thinking` blocks are thrown away. Consider an agent on Claude Fable 5.2 whose request builder rewrites an earlier message. The blocks after that edit fail the Claude API's preserved-thinking check, and if they are discarded they are not billed. Claude then redoes the reasoning it has lost access to, and output tokens can grow as a result. The opt-in setting that leads to this billing pattern is `drop_block`.